**The Slack Connector for Claude: An Overview**

The Slack connector is an entry in the Claude marketplace on claude.com. It links Claude to Slack, and the listing sums up its purpose in one line: "Send messages, create canvases, and fetch Slack data." The page offers an "Add to Claude" link.

The listing describes work that runs in two directions. One direction puts content into Slack: the connector lets users share messages and create canvases directly, which the listing says is meant "to simplify collaboration and boost productivity." The other direction brings content out of Slack. The connector can search and retrieve messages, channels, threads, files, and users, and the listing presents this as "giving Claude the context to streamline your work." Both benefits are the listing's own claims about the connector.

These abilities are offered as tools, the named operations that the connector makes available to Claude. The listing names 11 of them, in this order:

1. `slack_send_message`
2. `slack_search_public_and_private`
3. `slack_search_users`
4. `slack_search_channels`
5. `slack_search_public`
6. `slack_read_channel`
7. `slack_read_thread`
8. `slack_create_canvas`
9. `slack_update_canvas`
10. `slack_read_canvas`
11. `slack_read_user_profile`

Every name begins with the prefix `slack_`, followed by a verb: send, search, read, create, or update. The send, create, and update tools correspond to putting content into Slack, while the search and read tools correspond to fetching Slack data.